`IZoomVideoSDKVideoSource` is the interface from which a custom video source derives in the Zoom Video SDK for Windows. The deriving C++ class overrides five callbacks: `onInitialize`, `onPropertyChange`, `onStartSend`, `onStopSend` and `onUninitialized`. In the Zoom plugin's Send Raw Video example, the header `VideoSource.h` includes `zoom_video_sdk_interface.h` and uses the `USING_ZOOM_VIDEO_SDK_NAMESPACE` macro before declaring the class.

```cpp
#include "zoom_video_sdk_interface.h"

USING_ZOOM_VIDEO_SDK_NAMESPACE

class VideoSource : public IZoomVideoSDKVideoSource {
public:
    void onInitialize(IZoomVideoSDKVideoSender* sender,
                      IVideoSDKVector<VideoSourceCapability>* support_cap_list,
                      VideoSourceCapability& suggest_cap) override;
    void onPropertyChange(IVideoSDKVector<VideoSourceCapability>* support_cap_list,
                          VideoSourceCapability suggest_cap) override;
    void onStartSend() override;
    void onStopSend() override;
    void onUninitialized() override;
};
```